**Saving the sandbox choice in a file**

Darnell builds games on Linux and keeps a note of setup steps for Claude Code: start in Manual mode, run `/sandbox`, select auto-allow. He would like that choice written down as configuration instead of picked from a menu.

Claude Code can turn on its built-in Bash sandbox from a settings file. The sandbox limits what shell commands can reach, and its auto-allow mode reduces permission prompts without using a classifier. Two keys are involved, and both must be `true`: `sandbox.enabled` and `sandbox.autoAllowBashIfSandboxed`.

```json
{
  "sandbox": {
    "enabled": true,
    "autoAllowBashIfSandboxed": true
  }
}
```

He pairs this with `claude --permission-mode default`. The sandbox runs on macOS, Linux and WSL2, and some commands still prompt even in auto-allow mode.